`glab mr create/merge/close/reopen/note/update` became recognized commands in Claude Code 2.1.259. As a result, GitLab merge requests show as `MR !N` in the collapsed tool summary and refresh the footer MR badge. The release also improved `/install-github-app`: when run inside a GitLab repository, it explains that it is GitHub-only and points to the GitLab CI/CD docs.